**Claude asked for a tool, my function ran, and now I have a string. Where does it go?**

It goes into a `tool_result` block inside a user message. With the Claude API Python SDK, create one `tool_result` for every `tool_use` block in the response, copy that block's `id` into `tool_use_id`, and append all of them together as one message:

```python
results = [
    {
        "type": "tool_result",
        "tool_use_id": block.id,
        "content": RECORDS.get(str(block.input["id"]), "Not found"),
    }
    for block in response.content
    if block.type == "tool_use"
]
messages.append({"role": "user", "content": results})
```

`RECORDS` is a dictionary of product and supplier records from Anthropic's inventory example, and an unknown ID yields `"Not found"` as the content. Append the assistant's whole response before this message so that its thinking blocks go back unchanged.